**Will a new workspace make the failed refreshes succeed?**

*The old default workspace got archived before we finished migrating, and refreshes now return `invalid_grant`. I figure I'll set a new workspace and let the retry loop catch up.*

Shut the loop off now. In Linked billing (beta), the default workspace hosts requests made with customers' own access tokens, and archiving it revoked those customers' OAuth tokens. Until you choose a new default workspace, their refreshes get `invalid_grant`. Once you choose one, a refresh ends the customer's connection instead of repairing it.

So stop refreshing that workspace's customers first, then choose the new default workspace, then link again each customer who had a refresh token. Customers who never had one approve again instead.